**Two Gates Compared: Conflicts and Settlement Acceptance in `matter-update`**

Two checkpoints in the `matter-update` skill, part of the litigation-legal plugin in anthropics/claude-for-legal, can stop an update from being written. They differ in trigger, reasoning and remedy.

The conflicts gate comes first, and the skill labels it "unbypassable." Before logging anything, Claude is to look in the matter log, `_log.yaml`, for the matter's slug, which is its identifier. If the slug is absent, the instruction is to refuse and send the user to `/litigation-legal:matter-intake`. The reasoning is that intake runs the conflicts check and creates the matter workspace, and until then no `history.md` exists to append to.

The settlement-acceptance gate is narrower. It concerns a Strategy update in which the company accepts an offer, executes a settlement agreement or authorizes acceptance in principle. An offer or counter that is merely being logged passes without it. Here the skill has Claude read `## Who's using this` in the plugin's `CLAUDE.md`, and when the role is Non-lawyer, ask whether an attorney has reviewed the settlement with the user. The justification is that acceptance has legal consequences.

| | Conflicts gate | Settlement-acceptance gate |
|---|---|---|
| Checked | Before logging an update | When the update is an acceptance |
| File read | `_log.yaml` | `CLAUDE.md` |
| Stated reason | The conflicts check must run and the workspace must exist | Acceptance resolves claims, typically requires a release, and can affect insurance, tax and related matters |
| What is withheld | History for an unmanaged matter | The acceptance entry and any flip of `materiality` based on it |
| Way forward | Run `/litigation-legal:matter-intake` first | An explicit yes |